**Q: bug gets reported in slack. can claude fix it from there?**

Yes, with Claude Tag, Claude's Slack product on Team and Enterprise plans. Someone reports the bug in a channel, mentions `@Claude`, and the result comes back as a draft pull request. This use needs GitHub. Claude Tag has no access of its own to external systems at the start, so after launch the relevant repositories have to be granted to the Claude GitHub App. While working, Claude keeps code in an ephemeral sandbox instead of on your computer, and it posts a checklist in the thread as it progresses.